**SCIM secret token: shown once**

The SCIM secret token, the bearer token that an identity provider uses to push directory updates to Claude for Government, is displayed in full only once, immediately after it is created. The tenant administrator needs to copy it into the identity provider before clicking Done. From then on, the token table shows only a short hint made of the last few characters. A lost value is handled by generating a new token and revoking the old one.